Code that reads raw server-sent events from the Claude Messages API can detect the moment a web search begins by watching `content_block_start` events. No query is visible yet at that point, because `input` is `{}`. What identifies the call is the name `web_search`, its ID, and the block type, which is `server_tool_use`. An example content block from Claude Opus 5.6:

```json
{"type":"server_tool_use","id":"srvtoolu_014hJH82Qum7Td6UV8gDXThB","name":"web_search","input":{}}
```